# Decision guide: which skill governance posture fits your Claude organization?

In Claude, a skill is a set of instructions for a specific task, and a plugin is a package of skills plus connectors (links to tools such as Slack or GitHub). A governance posture is an organization's stance on how freely skills and plugins spread. No single switch sets it. It comes from three org-level settings in Organization settings > Plugins & skills (Policy tab), plus plugin group access, which decides which groups see or auto-install each plugin.

- **User-created skills** decides whether users can build their own.
- **Skill sharing** decides whether users can hand a skill or plugin they made to a teammate.
- **Publishing** decides whether users can publish to the org library.

| Posture | Skills | User-created skills | Skill sharing | Publishing |
|---|---|---|---|---|
| Admin curated | On | Off | Off | Off |
| Guided creation | On | On | On | Off |
| Fully open | On | On | On | Open |

**Choose Admin curated if skills and plugins should come from admins only.** Admins provision and users consume. Users cannot create personal skills, and both peer-to-peer and peer-to-org sharing are disabled.

**Choose Guided creation if users should build, with a review before wider distribution.** Users create personal skills and share skills and their own plugins with peers, but peer-to-org sharing is disabled. Champions, the enthusiastic adopters who drive adoption in each department, review the skills and promote the best to team plugins.

**Choose Fully open if users should share org-wide themselves.** Users create personal skills and share skills and their own plugins with peers and with the organization. Admins monitor skill adoption and usage and curate plugins, and champions run quarterly skill reviews.